**Misconceptions about streaming Claude Managed Agents sessions from Java**

Developers new to Managed Agents, which the Anthropic Java SDK exposes under `client.beta()`, can carry four wrong assumptions into their first event loop.

*"Idle means finished."* A session-idle event has a stop reason, and one value, `requires_action`, says that the session is waiting on the client. An unconditional `break` on idle abandons the session at that point. The exit needs a guard:

```java
if (event.isSessionStatusIdle()) {
    if (!event.asSessionStatusIdle().stopReason().isRequiresAction()) break;
}
```

*"An error event is the end of the session's work."* After `event.isSessionError()`, work can remain open. The loop should print or log the error and go on to the next event.

*"Any SDK version can loop over the stream."* Writing `for (var event : stream)` directly on the object returned by `client.beta().sessions().events().streamStreaming(session.id())` requires Java SDK 3.3.0 or later. The full pattern opens that server-sent events (SSE) stream in try-with-resources, sends the user message inside the block, and then starts the loop.

*"Nothing can be sent while the stream is open."* `client.beta().sessions().events().send(session.id(), ...)` can be called during streaming. The first user message goes out that way, just after the stream opens. A tool confirmation, which allows or denies a tool call that paused for the client's decision, goes out from inside the loop. Both kinds of event are attached with `EventSendParams.builder().addEvent(...)`, and only the event object passed to `addEvent` differs.